A freelance developer with an Anthropic API key wants to send his client's customer to the Verification Portal. He comes across a curl command aimed at `api.anthropic.com` and wonders whether to copy it into his script.

The command is the example request for Create Enrollment URL in the beta User Profiles API. It is a POST with an empty body, marked by `Content-Length: 0`, and it authenticates with a Bearer token:

```bash
curl https://api.anthropic.com/v1/user_profiles/$USER_PROFILE_ID/enrollment_url \
    -X POST \
    -H 'Content-Length: 0' \
    -H 'anthropic-version: 2026-10-21' \
    -H "Authorization: Bearer $ANTHROPIC_API_KEY"
```

It shows the request's shape, with the `uprof_...` profile ID in the path. For his purpose it is the wrong call, because he works on the Claude API, where an action URL is created instead. An enrollment URL is the link that sends a profile's end customer to the Verification Portal from Claude Platform on AWS.